**Pointing Token endpoint at a tunnel route**

**Token endpoint** in a Tunnel OAuth configuration should carry a tunnel hostname when browser sign-in succeeds but a Claude Enterprise MCP tunnel connector never connects. The usual cause is a token endpoint Claude can't reach. Route the authorization server through the tunnel, then, with an Owner, put that route's tunnel hostname in **Token endpoint** and in any **Registration endpoint**. Members have to connect again afterward.